`FileChanged` and `StopFailure` are the two Claude Code hook events whose `matcher` uses a narrower exact-match set: letters, digits, `_`, and `|` only. A hyphen, space, or comma keeps such a matcher on the regular-expression path, and `|` is the only separator for alternatives. The `FileChanged` matcher names literal filenames to watch, and the event doesn't follow the normal matcher rules when it builds its watch list.

```json
{
  "hooks": {
    "FileChanged": [
      {
        "matcher": ".envrc|.env",
        "hooks": [
          { "type": "command", "command": "/path/to/on-change.sh" }
        ]
      }
    ]
  }
}
```